**I'm building an admin screen with an "Edit credential" form. Which inputs can I leave enabled?**

An update to a vault credential in Claude Managed Agents (beta) can change three things: the secret values, the `display_name`, and, on environment variable credentials only, `injection_location`. That last object has two booleans, `header` and `body`, which decide where the secret is substituted in an outbound request.

Its fields merge one at a time, so sending `{"body": false}` turns off body substitution and leaves `header` as it was. An update that would disable both locations returns a 400, as does an explicit `null`. Show `mcp_server_url`, `secret_name`, `token_endpoint` and `client_id` as read-only, because they lock when the credential is created.